# Replay Theater: The Idea Compared with the Built Mod

Replay Theater is a Claude Code mod for stepping through the file edits of Claude's last turn. It began as one of ten mod ideas written by Claude, pitched as "Scrub through what Claude just did" and aimed at letting a developer review a long run in a minute. A short build prompt then selected it and two other ideas by number, asking for zips, tests in Claude Code and screenshots. The table sets the pitch beside the result.

| Aspect | Idea as written | Built mod |
|---|---|---|
| Opening | A pane opens by itself after each turn | A one-line hint appears above the prompt, and the pane opens only on request, with `/replay` or the Replay button |
| Recording | Each edit comes from `tool.call` | Each edit comes from `tool.call` |
| Interface | `ui.render` on `Pane`, with `Button` elements, for a timeline of edits | A `Pane` with `Button` elements and hotkeys, with an untested fallback to the `AbovePrompt` band |
| Slash command | Not mentioned | `/replay`, registered from `session.start` and handled in `command.run` |
| Diff size | Each step shows its diff, with no limit stated | One line of context around each change, and at most 12 lines per step |

The largest difference for a user is when the pane appears: the hint announces a replay, and the user decides whether to open it. The limit on diff size has a stated reason, which is that a Write tool call can replace a whole file. The `AbovePrompt` band named in the table is the area above the prompt where the hint is drawn.